**How do I switch on async tools? Python.**

Pass `async_tools` with the value `{"type": "enabled"}` when you create the session in Claude Managed Agents (beta, header `managed-agents-2026-04-01`). Async tools let the agent keep working and answering messages while its tool calls run. With the Python SDK, given an existing `client`, `agent` and `environment`:

```python
session = client.beta.sessions.create(
    agent=agent.id,
    environment_id=environment.id,
    async_tools={"type": "enabled"},
)
print(session.id, session.async_tools.type)  # sesn_01... enabled
```

The returned session reports the setting back, so `session.async_tools.type` reads `enabled`. The parameter is spelled differently in some SDKs: Java and PHP call it `asyncTools`, while C# and Go call it `AsyncTools`.